AllTrails, according to its own listing in the Claude marketplace, is "the world's most popular and trusted outdoor exploration platform." The listing puts the catalog at more than 500,000 curated trails and says that they come complete with reviews, photos and ratings. Those contributions are credited to a community of over 90 million trail-goers. The description and both figures are claims made on the plugin's listing page.